**Does Claude Tag come with a default monthly spend cap?**

*Q: About to flip Claude on for a Slack workspace we just connected. I'm guessing Claude Tag ships with some default monthly cap so costs can't run away?*

It doesn't. Until someone saves a limit in claude.ai, Claude Tag has no monthly spend limit of its own.

Check the Claude Tag spend limit before you turn Claude on in a newly connected workspace. If you use Anthropic's Terraform provider, do that ahead of applying an `anthropic_beta_claude_tag_slack_workspace` resource with `enabled = true`, because that setting turns Claude on in every channel without its own value. The provider works through the Claude Tag API, which is in beta and available to Claude Enterprise organizations only.